Before a host can poll for sessions on its own hardware, it needs an environment, an agent and an environment key. The key is minted in the Console (Environments, then the environment, then Keys) and stored after `ANTHROPIC_ENVIRONMENT_KEY=` in a `.env` file made with `cp .env.example .env`. Since the key belongs to the environment, that environment comes first: `ant apply .` creates it along with the agent and writes both IDs to `claude-lock.json`. This sequence, done once from `managed-agents/self-hosted-sandboxes/docker`, sets up Anthropic's claude-quickstarts self-hosted Docker demo by hand.